**The working folder for an ad performance recap**

The working folder is a single folder on the user's machine that Claude Cowork is pointed at for a task. For an ad performance recap it holds the platform exports, the campaign brief, and last period's recap deck, in a location such as `Campaigns / Spring-Launch / performance`. Cowork reads its inputs from this folder and writes the analysis, the recap deck, and the artifact link back into it.